An accounting student has an assignment to compare a company's financial statements. Before adding anything to Claude, he wants to know whether a plugin for financial data covers the statements that his course asks about.

The Zacks Data plugin in the Claude marketplace, which offers financial data from Zacks Investment Research, answers this in its list of tools. It names four:

```
get_balance_sheet
get_cash_flow
get_company_snapshot
get_income_statement
```

Three of the names refer to financial statements: the balance sheet, the cash flow and the income statement. The remaining tool, get_company_snapshot, refers to a snapshot of a company. He can check these names against his assignment, and if they match what he needs, he can use the "Add to Claude" link on the plugin's page at claude.com/marketplace/plugins/zacks-data.